**Code review: a Python script that counts Claude Academy completions**

A colleague at a Claude Enterprise organization (HIPAA readiness not enabled) submitted this script. It uses the Admin API through the Python SDK to print members who completed courses on Claude Academy, Anthropic's course site.

```python
client = anthropic.Anthropic()

enrollments = client.organization.academy.enrollments.list(
    order_by="updated_at", order="asc", limit=1000
)

# Only the first 1000
for enrollment in enrollments:
    if enrollment.badge_issued_at:
        print(enrollment.actor.email_address, enrollment.course_title)
```

**The request is fine.** Ascending `updated_at` order begins with the record changed longest ago, so a following run can resume from the last one read.

**The comment is wrong.** Looping over the result pulls in additional pages automatically. `limit` is a page size, so the loop does not stop after 1000 enrollments.

**The completion test is unreliable.** A member can complete a course that offers no badge, and a badge can be revoked or deleted. Compare `status.type` with `completed`.

**The actor is read unguarded.** `email_address` and `user_id` belong to actors of type `user_actor`, and Anthropic can add other types.

The corrected loop:

```python
for enrollment in enrollments:
    if enrollment.actor.type == "user_actor" and enrollment.status.type == "completed":
        print(enrollment.actor.email_address, enrollment.course_title)
```

**One note on the key.** The script relies on `ANTHROPIC_API_KEY`, which holds an Enterprise Admin API key with `read:academy`. Anyone with that key can read member emails and course records, so it belongs in a secrets manager. The environment should also run the latest SDK version.